A platform engineer at a publishing house is puzzled. The ticketing server that a plugin uses already appears among the MCP servers in his managed configuration, yet the plugin stopped connecting to it after he restricted plugins to approved addresses.

His deployment is Claude Desktop on 3P (third-party), and two keys are involved. The ticketing server has an entry in `managedMcpServers` whose `transport` is `policy-only`. The restriction is `allowedPluginMcpServers` (since version 2.2553.0), the list of URL patterns for remote servers that user-installed and marketplace plugins can connect. A `policy-only` entry does not allow its server once that list is set, so the server's URL has to be listed there too:

```json
{"allowedPluginMcpServers": [{"serverUrl": "https://tickets.example.com/*"}]}
```

He keeps the `policy-only` entry and adds the pattern alongside his existing ones. Claude Code managed settings, if present, usually win without `parentSettingsBehavior: merge`.